OpenTelemetry export is Claude Code's monitoring integration, and it works on any plan. Because of that reach, it can track usage from subscription sign-ins (Pro, Max, Team, Enterprise) that the Claude Code Analytics API doesn't return. It is also the option to consider for real-time monitoring, for custom metrics and for alerting, since the Analytics API supplies daily aggregates only. The tradeoff is complexity: the Analytics API gives detailed metrics without the complexity of the OpenTelemetry integration.